`./run_qt_demo.sh` launches videosdk-linux-qt-quickstart, the Qt template for the Zoom Video SDK for Linux. The Zoom plugin's video-sdk/linux skill installs `qt6-base-dev`, `qt6-tools-dev`, `libasound2-dev` and `cmake`, and exports `Qt6_DIR` before building. Set `QT_QPA_PLATFORM` to `offscreen` on a headless server or to `wayland` for Wayland; X11 forwarding uses `ssh -X` with `DISPLAY` set.

```bash
sudo apt install -y qt6-base-dev qt6-tools-dev libasound2-dev cmake
cd videosdk-linux-qt-quickstart/src
mkdir build && cd build
export Qt6_DIR=/usr/lib/x86_64-linux-gnu/cmake/Qt6
cmake .. && make -j$(nproc)
./run_qt_demo.sh

QT_QPA_PLATFORM=offscreen ./run_qt_demo.sh
QT_QPA_PLATFORM=wayland ./run_qt_demo.sh

ssh -X user@host
export DISPLAY=:10.0
./run_qt_demo.sh
```